Writing a technology review for his manager at an insurance software vendor, Tomás needs to say how recent the MCP effort to standardize checking and rewriting of agent requests is. The date to cite comes from the charter of the MCP Interceptors Working Group, the group that aims to standardize how context operations are intercepted, validated and transformed. The charter's changelog recorded the initial charter on 2026-04-21, and that was its single entry. Tomás can attach this date to the statuses he reports from the charter: SEP-1763: Interceptors was a Draft, the Go SDK and C# SDK reference implementations were In Progress, and the common sidecar runtime and the CLI client were both Ideating.